**An adapted model must name its starting point**

Checking a model adapted from an earlier part requires knowing which model it began as, and without that reference the check is impossible. For this reason the claude-for-manufacturing plugin's `quote-build` skill, which derives hours from a geometry estimate, blocks rung 3 of the hours ladder on the affected line. The geometry estimate contract states the blocking condition as a pair of values: `origin` set to `adapted_from_prior` while `base_model_ref` is left null.